**Q: Got three validators written (JSON, Python, regex). How do I route each output to the right one?**

Write one dispatch function that reads the test case's `format` field. The Claude Academy course "Claude with Google Cloud's Vertex AI" calls it `grade_syntax`, in Python:

```python
def grade_syntax(output, test_case):
    if test_case["format"] == "json":
        return validate_json(output)
    if test_case["format"] == "python":
        return validate_python(output)
    return validate_regex(output)
```

Here `validate_json`, `validate_python` and `validate_regex` each try to parse the output as their format and return 10 on success or 0 on failure. A format of `"json"` or `"python"` goes to its own validator. Any other value falls through to `validate_regex`, since the function has no explicit check for regex.